A request for a member-owned Plugin's shares does not need a beta header, provided that it sends `anthropic-version`. That version header becomes mandatory whenever the beta header is left off. The beta header in question, which List Plugin Shares (`GET /v1/organizations/plugins/{plugin_id}/shares`) accepts without requiring, is this one:

```
anthropic-beta: ce-plugins-2026-09-01
```

List Plugin Shares belongs to the Claude API's Plugins API, which only Claude Enterprise organizations can use.